**Decision guide: matching a need to a Claude Code feature from October 2026**

Claude Code 2.1.305 (October 20, 2026) and 2.1.307 (October 21, 2026) added several features that each answer one specific need. Find the need first, then check that the installed version, shown by `claude --version`, is recent enough.

**You have code that calls the Claude API and want it on API version `2026-10-21`.**
Run `/claude-api api-version` in Claude Code. The command arrived in 2.1.307 for that migration.

**You want a record of the moments when Claude Code's controls intervene in a tool call.**
Collect the OpenTelemetry event `claude_code.safety_event`, added in 2.1.307. Five kinds of control trigger it: permission rules, auto mode, safety checks, hooks and the sandbox. It covers three outcomes for a tool call: stopped, prompted, or sent back.

**A pull request is subscribed to Code Review through `@claude review always`, and you want that to end.**
Use `@claude review stop`, which 2.1.307 added to Code Review along with the alternatives `@claude review off` and `@claude review pause`. The subscription on that pull request ends, and no fresh review begins.

**A job in unattended retry mode should notice that a usage limit was lifted early.**
Unattended retry mode is `CLAUDE_CODE_RETRY_WATCHDOG`. Version 2.1.305 added `CLAUDE_CODE_RETRY_WATCHDOG_USAGE_LIMIT_RECHECK_MS` so that the mode detects a limit lifted before its reset.